`design_project_id` and `design_systems_migration_id` are optional fields on the Compliance API activity `design_project_statement_accepted`, which records a HIPAA organization member's choice to move Claude Design projects to claude.ai artifacts after seeing a statement. `design_project_id` appears only where the member moved one project. `design_systems_migration_id` (for example "dsmg_01HX...") names the migration that the member started or joined, using the value found on that migration's `design_systems_migration_started` activity, and is otherwise absent. A migration that never began has no started activity to match.